# Design note: publishing a Claude Code plugin for organizations that restrict plugins

A Claude Code marketplace entry declares where its plugin comes from. With a `command` source, the marketplace declares a command that produces the plugin. Publishers whose users work under managed settings should know how policy affects that choice, since those users generally resolve a policy refusal by identifying the setting behind it and asking their administrator for a change.

## `command` sources

If the administrator set `disableCommandPluginSources`, Claude Code refuses to run the declared command. The install or update stops with:

```text
Command-sourced plugins are disabled by your organization's managed settings
The plugin was not installed or updated and its command was not run.
```

An absent `disableCommandPluginSources` doesn't prove that `command` sources work. When it's unset, `allowManagedHooksOnly` alone has the same effect. The question for the administrator is whether the plugin can be published from a source type the policy allows. A GitHub entry is one other type, though whether it's allowed depends on the policy:

```json
{ "name": "my-plugin", "source": { "source": "github", "repo": "owner/repo" } }
```

## Marketplace and dependencies

Managed settings can block a plugin itself, its marketplace, or a dependency it needs. The general line is `Plugin "<name>" is blocked by your organization's policy and cannot be installed`, which ends `cannot be enabled` for an enable. An install or update may state the reason instead: `Plugin "<name>" is from marketplace "<marketplace>", which is blocked by your organization's policy` or `Plugin "<name>" depends on "<dep>", which is blocked by your organization's policy`. Users should ask their administrator which entry applies.